**Honestly, sending dummy requests to hold a cache open sounds like a hack that can't pay off. Did it ever beat the 1-hour option?**

Yes, on Claude Sonnet 5.5 when long pauses were occasional. A keep-alive request is a small call, sent with `max_tokens` at 1 in Anthropic's runs, that refreshes the 5-minute prompt cache during a pause. With pauses of 6 to 32 minutes before 5% of turns, keep-alive sessions averaged 16% less than the 1-hour setting; with 10% of turns paused, 8% less. Re-billing each keep-alive session's own tokens at 1-hour prices, which removes between-session noise, gave 15% to 16% less and about 10% less.

With a pause of 6 minutes or more before every turn, keep-alive cost more.